On a Friday afternoon, the owner of a wine shop needs two things: a total of last month's orders by region, and a price update on dozens of bottles at once. Her records already sit in Softr, the AI app builder, and she doesn't want to click through them one by one.

The Softr connector for Claude isn't only for building apps. Day to day, it lets Claude work with the user's data directly. Claude can search, filter and aggregate records, which handles the regional totals, and it can create or update records in bulk, which handles the price changes. She asks for both in the conversation, and Claude works on the records in her Softr workspace.